Too much delegation is the risk to watch when giving a recent Claude model helper agents. With Claude Opus 4.6, a lookup that one grep call would settle more quickly may be handed to a spawned helper, and Claude Opus 5 passes work along more readily than the models before it. Getting delegation started takes no explicit instruction: clearly defined helper tools, described in the tool definitions, are enough for Claude's latest models to use them unprompted. Anthropic calls this built-in capability subagent orchestration.